**What the `mcpdo` daemon token protects**

The daemon token in `mcpdo`, the experimental client in `@modelcontextprotocol/inspector`, controls who can command the daemon that holds your Model Context Protocol (MCP) connections. It does not limit what a connected server can do. A stdio server runs with your full user privileges. HTTP and SSE servers are different: they run no local code, so they need no process isolation.